**Q: If we choose Claude Managed Agents on Claude Platform on AWS, Anthropic runs it, but we still pay through AWS and it counts against our commitments. Have I understood that correctly?**

A: Yes. With Claude Managed Agents on Claude Platform on AWS, Anthropic operates the service and processes the data. Access and billing run through your AWS account, and usage counts toward your AWS commitments. Anthropic calls this option the right fit for teams that want the full Claude Platform, with new features typically available the day they launch. The other way for AWS customers to run Claude Managed Agents is Claude Managed Agents for Amazon Bedrock, which AWS operates.